Having approved a large order of brake pads and cables, a bicycle repair shop owner worries that the money has just left his account, days before rent is due.

It hasn't. The restock skill in Anthropic's Small Business plugin tells Claude not to pay anything. Purchase orders are staged, not paid, and no money moves in this command at all. What the run leaves behind is the order and a coded record for the future bill to match against.

Payment belongs to a separate command:

```
/pay-the-bills
```

When the supplier's bills land, `/pay-the-bills` runs the match, the cash check and the payment gate. The shop owner can approve his reorder today and make the payment decision later, once the bills have arrived.